Seven skills and a single connector come packaged together in one Claude Marketplace plugin for documentation work. The skills carry the names write-docs, write-openapi, configure-site, build-integration, document-code-change, cr-create and cr-review. The connection to mcp.gitbook.com is handled by a connector called Gitbook. The plugin that ships this combination is GitBook.